Raising or lowering a thinking budget between turns guarantees a miss on the cached messages of a Claude API conversation, on every model. Whether the cached tools and system prompt go with them is model-specific: they are lost only where the model renders the configuration in front of those levels. All of this follows from the configuration being written into the prompt itself. The settings involved are the thinking mode and, when extended mode is used, `budget_tokens`.